**How 14 operations fit into 8 paths: the shape of the Zoom Tasks API**

In a REST API, one path can carry several operations, because an operation is the pairing of an HTTP method with a path. The Zoom Tasks API shows this compactly. The inventory kept in the partner-built Zoom plugin, in Anthropic's knowledge-work-plugins repository, counts 14 operations, 8 path templates and 4 tags.

The Tasks tag is the largest, with 5 operations on two templates. The path `/tasks/items` carries two of them: GET lists tasks (`getMyTasks`) and POST creates a task (`createTask`). The path `/tasks/items/{taskId}` carries the other three, using GET, PATCH and DELETE.

The Assignee, Collaborator and Comment tags have 3 operations each, and each tag also uses two templates. One template takes GET and POST, and a longer one takes DELETE.

```
/tasks/items                                    GET, POST
/tasks/items/{taskId}                           GET, PATCH, DELETE
/tasks/items/{taskId}/assignees                 GET, POST
/tasks/items/{taskId}/assignees/{userId}        DELETE
/tasks/items/{taskId}/collaborators             GET, POST
/tasks/items/{taskId}/collaborators/{userId}    DELETE
/tasks/items/{taskId}/comments                  GET, POST
/tasks/items/{taskId}/comments/{commentId}      DELETE
```

Four tags with two templates apiece give the 8 templates, and 5 + 3 + 3 + 3 gives the 14 operations.

PATCH appears on only one line of the listing. Assignees, collaborators and comments are all nested under a task and are limited to GET, POST and DELETE, which leaves `PATCH /tasks/items/{taskId}` (`updateTask`) as the sole update operation that the inventory records.